**What `budget_reached` means for a session's state**

`budget_reached` appears as the `stop_reason` when a Claude Managed Agents session (beta) has consumed its budget, the spend cap set at creation. The session is paused and idle, not terminated. Its history and its sandbox are preserved, exactly as for any other idle session. To continue, change the budget or remove it; either action resumes the work that the budget paused.